Valuation Context in S&P Global's Corporate Development tear sheet changes when the acquisition target is a private company. The tear-sheet skill, published in the anthropics/financial-services repository, says to skip trading multiples, the table comparing a public company's valuation ratios with its peers'. Precedent transactions, meaning recent deals involving peers or the same sub-sector, are still considered useful, provided the data is available.